Mateo maintains an implementation of the Model Context Protocol (MCP) and hears that a last-minute repair to the specification is being voted on. He wonders whether it will land untested and whether anyone will tell the SDK teams.

A critical fix after MCP's hard freeze, 1 month before release, needs validation as well as votes. Maintainers of the affected implementations, Mateo among them if his is touched, review the change, and the relevant regression and conformance checks are run. When the change alters observable protocol behavior, the conformance tests are updated too.

The pull request is merged only after approval and validation. The primary release manager then records the vote, the decision, and the validation results, notifies the affected SDK maintainers, and updates both the SDK readiness summary and the release notes.